**The `multiagent` field on a listed agent**

`multiagent` is the block in an agent definition that sets up delegation in Claude Managed Agents (beta). An agent that has this block set can't itself appear in another agent's `subagents.predefined_agents` or `workflows.predefined_agents`, the lists of saved agents available for delegation and for dynamic workflows. A create or update request that references such an agent fails with a 400 validation error, because delegation reaches only one level of agents. These lists come with the `multiagent_20261001` type; on Amazon Bedrock the block accepts only the `coordinator` type.